**New to Claude here. The thinking titles example I found uses `claude-opus-5-6` and `"type": "adaptive"`. Is that exact combination required?**

It's one valid setup among several. Thinking titles, the short status lines streamed while Claude reasons, work on Claude 4 and later models, and either thinking mode qualifies: adaptive thinking or extended thinking. Supported models include Claude Sonnet 5.6, Claude Haiku 5.5, Claude Opus 4.8 and Claude Haiku 4.5.

What stays fixed is the Messages API setup: stream the request, set `thinking.display` to `"titles"`, and send the `thinking-display-titles-2026-12-01` beta, since the feature is in beta. One platform caveat applies: on Amazon Bedrock's `bedrock-runtime` endpoint, Claude 4.6 and earlier models might answer that header with a 400 error.